A medical writer at a small device company is halfway through drafting a study plan when one stage of the process breaks with an error. She wants to know whether she can try that stage again or has to abandon the run.

The clinical-trial-protocol-skill, in the GitHub repository anthropics/life-sciences, divides its work into steps, each driven by its own instruction file called a subskill. When a step fails or returns an error, the skill tells Claude to show the error message from that subskill and then ask: "Retry step? (Yes/No)". Answering Yes re-runs the failed step. Answering No saves the current state and exits the orchestrator, the top-level workflow that runs the steps in order. Because the state is saved, the writer can restart the skill later and resume.